A release engineer keeps a shell script that turns commit lists into release notes. She holds a token for Amazon Bedrock, has no AWS keys on the build machine, and wants to call Claude from the script without writing a program.

The `ant` CLI reads a Bedrock bearer token, a substitute for AWS credentials, from the `AWS_BEARER_TOKEN_BEDROCK` environment variable. Setting `ANTHROPIC_BEDROCK_REGION` directs the request to the `bedrock-runtime` endpoint. A first test with Claude Opus 5.6:

```bash
AWS_BEARER_TOKEN_BEDROCK="your-bearer-token" \
  ANTHROPIC_BEDROCK_REGION=us-west-2 \
  ant messages create \
    --model us.anthropic.claude-opus-5-6 \
    --max-tokens 1024 \
    --message '{role: user, content: "Hello!"}'
```

Some settings outrank the region and can send the request elsewhere, so she leaves them unset: `ANTHROPIC_API_KEY`, `ANTHROPIC_AUTH_TOKEN`, an `ant` profile, Workload Identity Federation variables and other cloud platforms' settings. Claude Opus 5.6 is a Covered Model, whose data retention requirement must be met before the call.